A tech lead named Adaeze committed her team's plugin option values to the project's shared settings file, so that everyone who cloned the repository would get the same setup. One week the values stopped taking effect for teammates who had updated.

The cause was a change in Claude Code. Plugin option values are stored under `pluginConfigs`, and Claude Code 2.1.207 (July 11, 2026) stopped reading them from the project-level `.claude/settings.json`. After that release, only three sources were honored for `pluginConfigs`: user settings, settings passed with `--settings`, and managed settings.

Adaeze therefore has to move the `pluginConfigs` entry out of the project file. Each developer can put it in their own user settings, the team can supply it through `--settings` when starting Claude Code, or it can go into managed settings.